**How do I decide which AI model my agent should run on?**

Balance three factors: capabilities, speed and cost. That is the advice in Anthropic's guide "Building effective AI agents," which compares the decision to picking a tool from a toolbox: nobody hangs a picture frame with a sledgehammer or demolishes a wall with a tack hammer. For multi-agent coding frameworks or complex financial analysis, the guide says you'll want the most capable model available. For processing thousands of straightforward customer support tickets or extracting data from forms, it says a lighter, faster model will do the job just as well at a fraction of the cost.